**What does the breakdown-to-next-report skill actually do?**

It is Chain 4 of the Claude for Manufacturing plugin, which lives in Anthropic's anthropics/claude-plugins-official GitHub repository. As a chain, it runs one skill into another: `breakdown-diagnosis` first, then `daily-production-report`. When a machine goes down, the first skill works out the likely causes. The second puts that diagnosis, along with the downtime it caused, into the downtime log and the exceptions of the next morning's production report. The plugin's README describes the project as a reference implementation, not actively maintained or monitored, and provided AS IS without warranty.